**Q: There are no results yet for my model-graded Claude eval, and I need the price of a single pass. Can I ballpark the token counts?**

Measure them. With no recent results file, do a small sample run. Then:

1. Sum the `usage` fields across all cases. Your eval is model-graded, so include the judge calls.
2. Multiply by the per-token prices of the provider you actually use. On Bedrock, Vertex or another provider, look those prices up instead of assuming Anthropic's first-party ones.
3. Price cached reads separately. They cost less than base input, and the rate differs by model.

The result is the cost of one pass at one rep, the unit for budgeting a hill-climb loop. Once a recent results file exists, sum `usage` from it instead.